**Why the second-opinion model is suddenly refused**

A circuit-board design tool uses one Claude model to work through layout problems and lets it consult another for a second opinion. Both were Claude Fable 5.1. The team upgraded only the working model to Claude Fable 5.2, left the consultant alone, and now gets a 400 `invalid_request_error`.

This setup is the advisor tool, which is in beta. The model doing the task is the executor, and the model it consults is the advisor. The rule is that an advisor must be at least as capable as its executor. For a Claude Fable 5.2 or Claude Mythos 5.2 executor, only two advisors qualify: Claude Fable 5.2 and Claude Mythos 5.2. Every other choice is rejected, Claude Fable 5.1 and Claude Mythos 5.1 included.

The team should set `model` in the advisor tool definition to `claude-fable-5-2` or `claude-mythos-5-2`.